**I want to swap between a pass/block check and a severity-style score behind one Python interface. Do the two Claude moderation approaches need different inputs?**

They don't. Anthropic's content moderation guide shows one Python function for each style, and both accept the message to check plus your list of unsafe categories:

```python
violation, violated_categories, explanation = moderate_message(comment, unsafe_categories)
risk_level, violated_categories, explanation = assess_risk_level(comment, unsafe_categories)
```

What differs is the JSON that each prompt requests from Claude. The binary version, `moderate_message`, asks for a Boolean `"violation"` field saying whether the message should be moderated. The graded version, `assess_risk_level`, asks for a numeric `"risk_level"` field on a scale from 0 (no risk) to 3 (high risk). Your call sites can pass the same arguments either way, and only the handling of the first return value has to change.